**Q: What kinds of problems does the cookbooks link-review command look for?**

The link-review command, defined in `.claude/commands/link-review.md` in the anthropics/claude-cookbooks repository, gives Claude four checks under the heading "Link Quality Checks":

1. **Broken Links**: identify any links that might be broken or malformed.
2. **Outdated Links**: check for links to deprecated resources or old documentation.
3. **Security**: ensure that no links go to suspicious or potentially harmful sites.
4. **Best Practices**: look for HTTPS where possible, relative paths for internal links, and stable, reputable sources for external links.

Claude applies these four checks to the links in the changed files named in the prompt. The command also carries a separate list of checks specific to Anthropic content.